A junior developer types "the tests are failing" into Claude Code and watches Claude search the repository and open several files before touching anything. She wonders how to get to the fix more directly.

How much Claude reads mostly depends on how much it has to figure out alone, says Lydia Hallie's article "Maximizing the value of your Claude Code sessions". A vague prompt triggers greps and file reads whose results stay in the context. "Fix the failing test in utils.test.ts" skips the searching and costs one Read call. An @-mention removes that call too:

```
Fix the failing test in @utils.test.ts
```

Claude Code attaches the file to the message before anything is sent, so it is in the very first request. The file takes the same room in the context either way. One mention per conversation is enough, since @-mentioning it again generally attaches a second copy.